A newly appointed security director at a university has a queue of agent requests and no idea what to do first. Jason Clinton, Anthropic's Deputy CISO, offers three starting points in his CISO guide to agentic AI.

First, pick the use case with the most internal pressure and run it through the guide's four questions, which its case study answers under untrusted content, actions, blast radius and observability. The goal is to find the conditions for approval, not to produce a verdict. Second, take the guide's seven requirements to the teams and vendors building agents whom you already pay, and ask your identity provider (IdP), SIEM and any agent vendor which they can show working in your stack today. Third, decide the trust boundary by writing down what counts as untrusted content, which makes every future agent decision easier.